`aws bedrock put-account-data-retention` is the AWS CLI command that sets an account's retention mode on Amazon Bedrock. An Enterprise Frontier Safeguards (EFS) platform, a company serving Claude to its own end customers, runs it with `--mode aws_review` to serve Claude Fable models or Claude Opus 5.6 to the customers who don't use EFS. The `--region` flag names the Region being configured.

```bash
aws bedrock put-account-data-retention --mode aws_review --region us-east-1
```